# One model name, three clouds: comparing LiteLLM routes for Claude's Office add-ins

A LiteLLM gateway can send requests from the Claude for Microsoft 365 add-ins to Amazon Bedrock, Google Cloud Vertex AI or Microsoft Foundry. LiteLLM is a third-party proxy; Anthropic does not endorse, maintain or audit its security or functionality, and these examples are informational.

Each example `config.yaml` has one `model_list` entry. All three keep `model_name: claude-opus-4-7`, and the provider is chosen inside `litellm_params`.

**Amazon Bedrock** takes the prefix `bedrock/`, the ID `us.anthropic.claude-opus-4-7` and an AWS region:

```yaml
model_list:
  - model_name: claude-opus-4-7
    litellm_params:
      model: bedrock/us.anthropic.claude-opus-4-7
      aws_region_name: us-east-1
```

**Vertex AI** takes the prefix `vertex_ai/`, a Google Cloud project and a location:

```yaml
model_list:
  - model_name: claude-opus-4-7
    litellm_params:
      model: vertex_ai/claude-opus-4-7
      vertex_project: your-gcp-project-id
      vertex_location: us-east5
```

**Microsoft Foundry** takes the prefix `azure_ai/`, a base URL ending in `/anthropic`, and the Azure key in two places, once as `api_key` and once as the `x-api-key` header:

```yaml
model_list:
  - model_name: claude-opus-4-7
    litellm_params:
      model: azure_ai/claude-opus-4-7
      api_base: https://your-resource.services.ai.azure.com/anthropic
      api_key: os.environ/AZURE_API_KEY
      extra_headers:
        x-api-key: os.environ/AZURE_API_KEY
```

Of the three, only the Foundry entry names an API key and a base URL, and only the Bedrock entry has `us.anthropic.` in its model ID. The values `your-gcp-project-id` and `your-resource` are placeholders for your own project and resource.

None of these entries is a complete file. Each example ends with the same block:

```yaml
litellm_settings:
  drop_params: true

general_settings:
  master_key: os.environ/LITELLM_MASTER_KEY
```

The `LITELLM_MASTER_KEY` variable has to be set before the proxy starts, since a proxy with no master key lets every request through without authentication.